A query in `/math-proof:siege`, a skill of Anthropic's math-proof plugin, is a file holding one question that the judge writes for a worker sub-agent, and it must be self-contained. The worker sees only that file followed by the complete problem statement: no summary, no ledger, no other results and no other round. The judge therefore includes inline any prior result or partial argument that the query builds on, splicing long passages in from the answer file with the shell rather than retyping them. The problem statement itself is not copied into the query.